# Where background compaction runs: an overview

Background compaction, also called async compaction, lets an application request a summary of a Claude conversation while the conversation carries on, and swap the summary in when it arrives. The feature belongs to the Messages API, is in beta, and covers select models only.

Access depends on the beta header `compact-2026-09-04`. A beta header is the mechanism by which Claude Platform opens experimental features and new model capabilities to developers before they join the standard API.

The beta is offered on the Claude API, Amazon Bedrock, Amazon Bedrock (bedrock-runtime), Claude Platform on AWS, Claude Models on Google Cloud (Google managed), and both forms of Microsoft Foundry, hosted on Anthropic and hosted on Azure. Each platform has its own model list, so a developer has to check the platform and the model as a pair.

The Claude API has the longest list, with 18 models:

| Family | Supported on the Claude API |
| --- | --- |
| Fable | Claude Fable 5.2, 5.1, 5 |
| Mythos | Claude Mythos 5.2, 5.1, 5, and Claude Mythos Preview |
| Opus | Claude Opus 5.6, 5.5, 5, 4.8, 4.7, 4.6 |
| Sonnet | Claude Sonnet 5.6, 5.5, 5, 4.6 |
| Haiku | Claude Haiku 5.5 |

No other platform lists Claude Mythos Preview for background compaction.

Microsoft Foundry (hosted on Azure) sits at the other end with seven models: Claude Opus 5.5, Opus 5, Opus 4.8, Sonnet 5.6, Sonnet 5.5, Sonnet 5, and Haiku 5.5. That list is shorter than the one for Microsoft Foundry (hosted on Anthropic), which has 17.